**District IT here, doing a vendor review. What security controls back Claude for Teachers?**

Data in Claude for Teachers is encrypted with AES-256 at rest and TLS 1.2 or better in transit. Every system that holds your data requires multi-factor authentication, and access is restricted to staff who need it. Third-party audits and penetration testing take place annually, and Anthropic's certifications, including SOC 2, are at its Trust Center.

Two provisions give you oversight. Anthropic provides advance notice before it adds a new subprocessor, with 15 days to object. Districts can also audit Anthropic's controls once a year.